**Where to find examples of "perfect" output for a Claude prompt**

Showing Claude what "perfect" output looks like for a particular use case requires input/output pairs that are already known to be good. Responses that earned a score of 10 qualify, and if none reached 10, those with the highest available score are used. Each such response goes into the prompt as an example, together with the input that produced it. These scored pairs come from running prompt evaluations.